Who decides what a Claude coding agent can open or run? The developer's application does, because it executes the agent's file operations and commands itself. For an agent handling code that isn't trusted, two safeguards should accompany this setup. One is a working directory that is constrained, and the other is an allowlist of commands. The control sits with the application because the text editor tool and the bash tool on Claude Platform are client-executed.